Ahead of a release freeze, Hana, who ships a hotel chain's mobile app, switched off Claude's automated pull request fixes for the repository. An hour later a new commit from Claude appeared on an open pull request.

That is how PR Steward behaves. Turning it off stops it from starting on more pull requests, but it keeps working for a time on ones that carry the `claude-pr-steward-watching` label. To stop it there as well, remove the label from the affected pull requests first, and then turn off PR Steward on the **Claude Ship** page.

Hana turned it off before touching the labels, so she removes them now, which stops PR Steward. One exception applies: removing labels afterward isn't the fix if the GitHub organization is linked to more than one Claude organization. Hers is linked to one.